**Merged or single-source settings in a Claude Code mod**

A Claude Code mod may want the combined settings, with every source in use merged by precedence into a single object keyed like `settings.json` (`permissions`, `hooks`, and so on). It may instead want only what one source says, in which case an empty source comes back as `{}`. One method on the mods API (`$`) serves both needs: `$.settings.read`, called bare for the merged object or with a `source` for just that one.

```javascript
// {} if the policy source has no settings
const fromPolicy = await $.settings.read({ source: 'policy' })
```